Before creating a key for organization management, check which platform the organization runs on, since the credential may come from the cloud platform instead. This applies in two cases: Claude Platform on AWS and Claude Models on Google Cloud (Anthropic managed). A developer on one of them who plans to call Admin API endpoints uses the credentials of that platform. Those credentials take the place that an Admin API key fills for a Claude Console or Claude Enterprise organization.